**Callbacks, session status and helpers in the Zoom Video SDK for Linux**

Four common needs in the Zoom Video SDK for Linux are met on the same object. Event callbacks are handled through `addListener()` and `removeListener()`. Whether the client is in a session right now is answered by `isInSession()`. The session itself is reached with `getSessionInfo()`, and a feature helper such as the one for video comes from a `get*Helper()` method. The Zoom plugin's video-sdk skill places all of them on the `IZoomVideoSDK` singleton.

```cpp
IZoomVideoSDKVideoHelper* video = video_sdk_obj->getVideoHelper();
```